Finding a lawyer to review a worker classification can start with a professional regulator's referral service: the state bar in the US, the SRA or Bar Standards Board in England & Wales, the Law Society in Scotland, Northern Ireland, Ireland, Canada or Australia, or the equivalent in another jurisdiction. Non-lawyers seeking an attorney, solicitor, barrister or other authorised legal professional get this pointer from the `worker-classification` skill in the employment-legal plugin of Anthropic's claude-for-legal GitHub repository.